**Where Claude Code cloud sessions run**

Claude Code cloud sessions, formerly Claude Code on the web, run on Anthropic-managed cloud infrastructure. According to Anthropic's changelog entry on their general availability, a cloud session keeps working when the user's laptop is closed. The practical result is that a person can hand off a task and step away, instead of keeping their own computer open until the task finishes.